**Agent team panes won't open in my iTerm2 window. Fix?**

Switch Claude Code to iTerm2's own panes. Set `teammateMode`, the setting that controls how agent team teammates are displayed, to `"iterm2"` in `~/.claude/settings.json`, then restart:

```json
{
  "teammateMode": "iterm2"
}
```

This value has a restriction: teammates start only when you run Claude Code in iTerm2 with `it2` set up. Setting up `it2` means installing the `it2` CLI and turning on **iTerm2 > Settings > General > Magic > Enable Python API**. Also, if you set usage tags with `/tags`, usage from teammates in iTerm2 panes without tmux isn't tagged. Agent teams are experimental and have to be enabled with `CLAUDE_CODE_EXPERIMENTAL_AGENT_TEAMS=1`.